**Checking what an uploaded Plugin version contains**

To confirm that a skill such as `review-pr` is part of a freshly uploaded Plugin version, look for its entry in the upload's response. A sample entry reads `{"description": "description", "name": "review-pr", "type": "skill"}`. Such entries make up the `components` array returned by Create Plugin Version (`POST /v1/organizations/plugins/{plugin_id}/versions`); a null value there means the contents were not enumerated. Only Claude Enterprise organizations have the Plugins API, and it is closed to Claude Platform (Claude Console) organizations and to those with HIPAA readiness enabled.